A freelancer building a log-analysis helper has two machines to choose from for a first try at running agents locally. One is his everyday laptop, full of client repositories and saved keys. The other is an empty virtual machine.

For the Docker Compose stack of self-hosted Claude Managed Agents, the empty machine is the right pick. The stack runs the server, a PostgreSQL database, and workers on a single Docker host, and each session gets its own sandbox container. The agent's tools run in containers on that same host, so the stack belongs on a machine that holds nothing you need to protect. His laptop doesn't meet that condition. He installs Docker Engine on the virtual machine and runs this development-only stack there.